**Lab: add a late rule to a recipe assistant with the Python SDK**

In this lab you give Claude Opus 5.6 a new instruction partway through a chat by placing a system message in `messages`, using the Claude Messages API.

```python
client = anthropic.Anthropic()

response = client.messages.create(
    model="claude-opus-5-6",
    max_tokens=1024,
    cache_control={"type": "ephemeral"},
    system="You are a recipe assistant. Be concise.",
    messages=[
        {"role": "user", "content": "Suggest a soup for tonight."},
        {"role": "assistant", "content": "Try a red lentil soup with cumin."},
        {"role": "user", "content": "List the ingredients."},
        {"role": "system", "content": "From now on, give all quantities in metric units."},
    ],
)

for block in response.content:
    if block.type == "text":
        print(block.text)
```

**Step 1: split the instructions.** The persona holds for the entire chat, so it lives in the top-level `system` field. The metric rule became relevant only later, so it goes into `messages` and applies from that position onward.

**Step 2: build the message.** It follows a user turn and ends the list. A plain string is used for `content` here, and content blocks would work too, just as in `user` and `assistant` turns. The ordinary `client.messages.create` method sends plain text like this.

**Step 3: read the reply.** Iterate over `response.content` and print the blocks whose `type` is `"text"`.

**Step 4: look at caching.** The top-level `cache_control` argument enables automatic prompt caching, in which a request caches the conversation so far and the following request reads the unchanged prefix. Appending the metric rule alters no byte of the earlier turns. Expect `cache_creation_input_tokens` and `cache_read_input_tokens` to be 0 in this lab, because the chat is shorter than the minimum cacheable prompt length. They stay at 0 until the conversation grows past it.